On tasks that ran for long stretches, earlier Claude models may have lost track of a user's context, preferences and skills, and may have needed reminders. Anthropic says Claude Fable 5 keeps applying all three through a whole task, including one lasting days. This does not make good habits obsolete. By Anthropic's account, following prompting best practices, supplying context and building skills (which capture repeatable processes such as customer feedback analysis) makes Claude Fable 5 perform better still.